Between sessions, the memory of Claude Managed Agents can be verified and enriched. The name for the process that does this work is dreaming. This claim comes from how Code with Claude describes its talk "Memory and dreaming for self-learning agents", which says the talk walks through "how dreaming verifies and enriches memory between sessions" as well as design considerations for memory architectures.